Nothing arrives. A developer at a brewery watches the logs of the batch-tracking server while a colleague tries to hook it up to Claude, and not a single call shows up, even though every container looks healthy.

One cause to rule out is a missing certificate on the MCP tunnel, the Claude Enterprise path that carries a connector's requests to an MCP server. As long as the tunnel's page in claude.ai shows **Needs certificate**, Claude sends that tunnel no requests, which would explain the silent logs. An Owner or Primary Owner can confirm the state by opening the page from **Organization settings > Tunnels**. If the label is there, the tunnel has to have a certificate before Claude sends it anything. If it isn't, the next checks are the connector URL's subdomain and path. For a research preview tunnel, this guidance holds only from release 3.0.0.